**Our scheduled job only accepts an API key, and it needs to grant the admin role. Any path forward, and what's the catch?**

There is one. By default, API keys can't manage admins through the Admin API, which covers inviting an admin, granting the admin role, and changing or removing an admin. An admin can make an exception by turning on **Allow API keys to perform sensitive actions** on the Security page in the Claude Console.

A second condition applies to a personal key or service account key: its linked account must also be an admin.

The catch is exposure. With the exception on, someone who finds a leaked key can perform sensitive actions as well, so turn it off once nothing needs it.